**Q: Weird one: after a sign-out, an engineer's Claude Code cloud session threw a failure mid-task but is still listed as running. Half-revoked?**

That matches how the Claude Enterprise sign-out behaves. The beta Admin API request `POST /v1/organizations/users/{user_id}/sign_out` doesn't end Claude Code cloud sessions, whether they run on Anthropic's infrastructure or in one of your self-hosted environments. Work that's in progress when the request is sent, or that starts soon after, can fail, but the session itself continues.

Routines aren't stopped either: those that run on a schedule or on GitHub events keep starting new sessions. Switching to the **Sign out everywhere** action on the Members page in claude.ai won't change the outcome, because it leaves these running too.